The digest skill of Anthropic's Enterprise Search plugin has Claude extract key items from all gathered activity and sort them into four categories: Action Items, Decisions, Mentions and Updates. Action Items include four kinds of thing. They are direct requests made to the user (such as "Can you...", "Please..." or "@user"), tasks assigned or due soon, questions awaiting the user's response, and review requests.